For every country guide, a study-abroad app generates several drafts and keeps the one an editor prefers. Its developer, who serves readers in English and Chinese, wonders whether Anthropic's research-agent scores were produced the same best-of-several way.

They were not. Anthropic's November 3, 2026 measurement on DeepResearch Bench II gave each task one attempt and repeated each setting for 3 runs, where a setting is a model plus an effort level, the control that trades cost for intelligence. The full benchmark has 132 research tasks across 22 domains, graded against binary rubrics derived from experts. Anthropic used a 50-task subset drawn from all themes, half English and half Chinese, and ran every setting on the Messages API with adaptive thinking.

The language mix suits this app, so the scores for Claude Sonnet 5.5 and Claude Opus 5.5 are a starting point for single drafts. Picking among drafts needs its own test.